# Four mistaken beliefs about Claude's text editor tool

The text editor tool is an Anthropic-defined tool, used through the Messages API, that lets Claude view and change text files. It is client-side: Claude sends a request in a `tool_use` content block, and your application performs the file operation. Each belief below leads to a broken integration.

**"Every operation is a separate tool."** There is one tool name, `str_replace_based_edit_tool`, and it covers `view`, `str_replace`, `create` and `insert`. Although the name contains `str_replace`, it appears on all four kinds of call. To learn which operation is wanted, read `command` inside the block's `input`. A `path` accompanies every command.

**"New text always arrives under the same key."** The key depends on the command. A `create` call holds its content in `file_text`, an `insert` call in `insert_text`, and a `str_replace` call in the pair `old_str` and `new_str`.

**"`insert_line` is the line that the new text pushes down."** It is the line that the new text follows. With `insert_line` set to 15, the text lands between the current lines 15 and 16. The value 0 means the very beginning of the file. An `insert` call therefore has three parameters besides `command`: `path`, `insert_line` and `insert_text`.

**"`old_str` only has to look similar to the file."** The `str_replace` command exists for precise edits, and `old_str` must equal the text in the file exactly, including whitespace and indentation. A tab is not a match for four spaces. This input fits a line indented by four spaces:

```json
{
  "command": "str_replace",
  "path": "primes.py",
  "old_str": "    for num in range(2, limit + 1)",
  "new_str": "    for num in range(2, limit + 1):"
}
```